**Filling in a feature comparison table. What do I put under "ZDR" for Claude's progress updates: a plain yes?**

Write "eligible, with restrictions." Progress updates, the short notes that supported Claude models write between tool calls, are eligible for zero data retention (ZDR). The qualifier is that restrictions apply to Covered Models, so a bare "yes" would drop a condition. Check whether the model you use is a Covered Model before treating the eligibility as unconditional.

For the neighboring columns, the feature is in beta on select models, including Claude Fable 5.2 and Claude Opus 5.6. It's shown through the Messages API by setting `thinking.display` to `"updates"` and sending the `thinking-display-updates-2026-08-18` beta with each request.